**Q: Our roadmap has way more on it than my team can build this quarter. What does the roadmap skill in Anthropic's PM plugin say to do about that?**

Cut scope. The roadmap-update skill, part of the product-management plugin in Anthropic's knowledge-work-plugins GitHub repository, starts from the rule that when roadmap commitments exceed the team's capacity, something must give. It then rules out one tempting fix: "Do not solve capacity problems by pretending people can do more — solve by cutting scope." The gap between what has been promised and what the team can deliver should therefore be closed by reducing the work on the roadmap, rather than by assuming that the same engineers will produce more than the capacity estimate allows.